Error handling for declined requests remains necessary after you turn on the Claude API's server-side fallback beta. All of the models tried may turn the request down. The usage record then looks the same as for a successful fallback: `usage.iterations` lists `message` entries and ends in `fallback_message`. In `content`, every handover has its `fallback` block. What separates this turn from an answered one is the stop reason, so check whether `stop_reason` equals `refusal`.